Sorting a batch of files before a Claude API citations request comes down to what each file contains. A .csv export or an .md readme is plain text from the start, so uploading it is possible with an explicit `text/plain` content type. A .docx contract draft or an .xlsx price sheet needs a conversion to plain text first, and that text then goes straight into the message content. The extra step exists because .docx and .xlsx are among the file types that the `document` block doesn't support.